**I heard Delight.ai's pull requests about doubled after it started using Claude Code. True?**

Yes, that is what Clara Park, a software engineer on Sendbird's AI/ML team, told Anthropic in the Delight.ai case study. Her words were: "Since adopting Claude Code in November, our weekly pull request creation and PR merge counts have roughly doubled." She gave figures for both counts. In early November the team had around 700 pull requests (PRs) created and 600 merged per week. By May it was closer to 1.6K created and 1.3K merged per week. Park noted that the increase also aligns with the growth in their Claude Code token usage.